A smart-home assistant discovers new devices while a conversation is open, and each device brings a tool nobody knew about at the first request. A firmware update can also change an existing tool's inputs. On Claude models with preserved thinking, editing `tools` directly can invalidate earlier thinking.

For either event, define the tool in a `tool_addition` block of a mid-conversation system message, and send the beta header `inline-tools-2026-09-15`.

If the platform doesn't take that header, a newly learned tool has a second route. Add it to the end of `tools` with `defer_loading: true`. That isn't a change for the prefix check, the test of whether content before a thinking block is unchanged. Then offer the tool by name in a `tool_addition` block, with the beta header `mid-conversation-tool-changes-2026-07-01`. This second route is for newly learned tools.